Mireille runs IT for a logistics company on a Claude Enterprise plan. Every quarter she copies the names of everyone in the "Dispatch" access group into a spreadsheet by hand, and the list is stale within a week. She wants a script to pull it instead.

The Claude API has an endpoint for this job: List RBAC Group Members. A `GET` request to `/v1/organizations/rbac_groups/{rbac_group_id}/members` returns the people who belong to one RBAC Group, with the group's ID placed in the path.

```bash
curl https://api.anthropic.com/v1/organizations/rbac_groups/$RBAC_GROUP_ID/members \
    -H 'anthropic-version: 2026-10-21' \
    -H "Authorization: Bearer $ANTHROPIC_API_KEY"
```

The endpoint is part of the RBAC Groups API, and that API is offered only to Claude Enterprise organizations. Mireille's company qualifies, so her script can replace the spreadsheet.